An April 2 session on using Claude Code with Google Cloud's Vertex AI was later run again as a rebroadcast, so attendees of the second showing watched a recording. The live element was the chat, where, according to the event page on claude.com, members of the Anthropic team would take questions from the audience. The webinar offered in this pre-recorded format was "Ship Code Faster with Claude Code on Vertex AI".